**Hey all! I got resuming working on single Claude calls and I love it. Next sprint we move overnight jobs to the Message Batches API, and another team uses message threads. Safe to copy my loop over as is?**

Check before you copy it. Resumable Messages, the beta that continues a paused turn using a token from the response, has separate rules for use with the Message Batches API and for use with message threads. A loop that works for single requests hasn't been shown to satisfy either set, so review the special-case rules for each feature first.

The general conditions hold too. Requests need the beta header `resumption-2026-10-08` and a supported model, for example `claude-sonnet-5-5` or `claude-opus-4-8`. On Amazon Bedrock's `bedrock-runtime`, the feature works through InvokeModel only, not Converse, and not in AWS GovCloud.